**Telling Claude where to send a user's file**

To get a file from Claude, a connector's TypeScript MCP server replies to the first tool call with a target: the file's `id` as `fileId`, a signed `url`, a `Content-Type` header, and `credentials: "omit"`. The target goes in `uploads` under `_meta`, keyed by the experimental extension's ID, next to a `requestState` string that Claude sends back. Anthropic's sample on `@modelcontextprotocol/server` 2.4.0 makes an exception for a file carrying inline `data`, which it refuses with `resultType: "complete"` and `isError: true`. The reply that requests the upload has the `resultType` `"input_required"`.

```ts
return {
  resultType: "input_required",
  requestState,
  _meta: {
    "io.modelcontextprotocol/files": {
      uploads: [{ fileId: file.id, url, headers: { "Content-Type": file.mimeType }, credentials: "omit" }]
    }
  }
};
```